Marinas across the coast use one vendor's Claude-based berth-reservation assistant. A technician at one marina is creating that marina's own bucket and notices a parameter that defaults to blank. Since blank is allowed, she is about to skip it.

The parameter is `UserProfileId` in the Enterprise Frontier Safeguards (EFS) S3 storage template, and her case is the one where it must be filled in. A bucket for one customer of a company that offers Claude to its own customers is not to be deployed without it. With a value, the stack's roles accept only the calls that Anthropic makes for that customer. Left empty, they accept calls for the whole organization named by `OrganizationId`, which can include the vendor's other marinas.

The vendor has the ID. It matches `^(uprof_[A-Za-z0-9_]{1,58})?$` and goes at the end of the deploy command:

```bash
UserProfileId=uprof_011CZkZCu8hGbp5mYRQgUmz9
```